To stop sending new voice recordings to Anthropic, or to change between deciding per conversation ("Ask each time") and sharing eligible conversations automatically ("Always allow"), a Claude user on iOS or Android has two routes. While in voice mode, the user can tap the settings button in the bottom left corner. Otherwise, on a Free, Pro, Max, or Ultra plan, the toggle "Allow us to use your voice data" is found under Settings > Privacy.